Rate Limits API is the name Claude Platform gives to its rate limit reporting endpoints. A caller can request a report for an organization or for a workspace, and the report endpoints accept filters. The API falls under organization management, and the endpoints and their filters are written up at `https://platform.claude.com/docs/en/manage-claude/rate-limits-api.md`.